# Design note: authenticating a scheduled worker to an MCP server

**Context.** A worker process calls tools on an MCP (Model Context Protocol) server on a schedule. No person is present when it runs. The standard MCP authorization flow opens a browser so that a user can log in and grant permission, which this worker cannot do.

**Decision.** The worker will use the MCP OAuth Client Credentials extension, `io.modelcontextprotocol/oauth-client-credentials`. Background services, CI/CD pipelines, server-to-server integrations and daemon processes are the cases it is meant for. The extension rests on the Client Credentials Grant of OAuth 2.0, defined in section 4.4 of RFC 6749, in which the client authenticates with application-level credentials rather than credentials delegated by a user. Team members who want the underlying OAuth rules should read that part of the RFC.

**Risk.** Not every MCP client implements this extension. Support varies by client, so the design cannot take it for granted that whichever client the team picks will perform the grant.

**Mitigation.** Before committing to a client, an engineer checks the MCP client matrix, which lists where each MCP client currently stands on implementing the extension. The official MCP SDKs for TypeScript (`@modelcontextprotocol/client`) and Python (`mcp`) have built-in support for client credentials authentication, and both acquire and refresh tokens automatically.

**Reference material.** For source code and reference implementations, the team consults the `ext-auth` repository at github.com/modelcontextprotocol/ext-auth.

**When to revisit.** Should the integration later gain a human user who ought to authorize access explicitly, the standard MCP authorization flow becomes the right choice in place of client credentials.